**The "Share" button in Claude Docs**

"Share" is the button that gives other people access to a doc in Claude Docs. A new doc is private to the person who created it, and sharing works the way it does for any artifact in Claude: open the doc and click "Share." One limit applies on mobile. The Claude app for iOS and Android doesn't let you change a doc's sharing settings, although you can ask for, view, and edit docs there.